During code review on an invoice-processing agent, a teammate spots a credential pasted into a `.env` file and copied into the container image. The author says it was the quickest way to get the process connected to Claude Managed Agents through the Claude API.

The credential is `ANTHROPIC_ENVIRONMENT_KEY`, the environment service key used with self-hosted sandboxes (beta). It authorizes the worker, the process you run on your own infrastructure, to do two things: poll the environment's work queue and submit results back to sessions.

A secrets manager is the right place for it. Environment files and sandbox images are not. If the team suspects that the key was exposed, for example because the image was shared widely, they should rotate it immediately by revoking it and generating a replacement. Revocation is validated on every request, so it takes effect on the worker's next call.